Coverage of a codebase builds up through regular scanning, because one run may surface findings that another run over the same code does not. Results vary from run to run, and a repeated scan is also said to find more as the underlying models improve. Both the claim about improvement over time and the advice to scan regularly come from the README of the Claude Security plugin for Claude Code, whose scans are nondeterministic.